**Q: I have custom tools alongside computer use on Claude Sonnet 5.6, and I relied on the fine-grained tool streaming beta for them. What do I use now?**

Use a setting on the tool itself. Add `eager_input_streaming: true` to the definition of each user-defined tool (a tool you wrote yourself) that needs it, and leave your other tools alone.

The `fine-grained-tool-streaming-2025-05-14` beta header has to come out. A Claude Sonnet 5.6 request that combines that header with the `computer_toolset_20260801` toolset returns a 400 error. Since the toolset is the only computer use version Claude Sonnet 5.6 accepts, a computer use request on this model can't carry the header, and the per-tool `eager_input_streaming` field takes its place.